**Q: I've always assumed a refusal is just a refusal, so I handle every declined Claude request the same way. Is there really any more detail to work with?**

There is. On Claude Platform, a refusal (a request the model declines) has a refusal category, and that category can take several values. The Refusal categories reference goes through them and answers three questions for each value: what it covers, which models return it, and how to handle it. So before keeping a single code path for all refusals, compare the handling guidance across the values. Check the model information too, so you know which categories the Claude models in your application return.

You can read it at https://platform.claude.com/docs/en/build-with-claude/refusals-and-fallback/reference/categories.